The `.0` in `activity_types[].0` is an element position. When a value in an array query parameter fails validation, the Claude Platform Compliance API writes the parameter name, then the position of the element, then the failed constraint:

```text
activity_types[].0: Input is not one of the permitted values.
```

Here the element at position 0 of `activity_types[]` is not a supported activity type. The error is a 400 `invalid_request_error`, and correcting the named parameter resolves it.